**If I have to leave Claude Opus 4.5, which model is the intended successor, and will it cost me more?**

Move to Claude Opus 5.6, the current Opus model and the recommended replacement for the deprecated Claude Opus 4.5. Its base price is lower and its limits are higher:

| | Claude Opus 4.5 | Claude Opus 5.6 |
| :-- | :-- | :-- |
| Context window | 200K tokens | 1M tokens |
| Max output (synchronous Messages API) | 64K tokens | 128K tokens |
| Input / output per MTok | $5 / $25 | $4 / $20 |

MTok means one million tokens. These prices are per token, and the tokenizer introduced with Claude Opus 4.7 fits fewer words into the same number of tokens, so compare costs on your own workload. Claude Opus 4.5 retires on January 22, 2027.